A reader agent working over the CLI transport needs a shell to reach the Contract Reasoning engine, so it gets Bash, scoped as `Bash(node:*)`, in place of MCP tools. It has no ToolSearch, which keeps it from finding another server. Anthropic's documentation warns that `node -e` can run anything, so the scoping raises the cost of an injection without containing one. In the experimental Claude for Healthcare plugin, this counterpart to `documents-reader-mcp.md` is `documents-reader-cli.md`.